**Who votes on the people who run an MCP release**

More than half of the Core Maintainers voting in favor is the threshold for choosing who runs a Model Context Protocol (MCP) release. The electorate counts Lead Maintainers and leaves out emeritus members. Only the project's Maintainers are candidates, and a Maintainer is free to put their own name forward. The two posts filled this way are primary release manager and secondary release manager. An identical nomination and voting process is available to Core Maintainers when someone holding either post becomes unavailable and needs replacing.